**Ordering content within an output shape**

An output shape, meaning the form a Claude API prompt specifies for the response, also decides the order in which content appears. The content the user acts on belongs at the start. Claude writes output tokens one at a time, so whatever comes first in the shape is produced first, and placing the actionable part there makes the earliest tokens useful.